**Output token pricing: five times the input rate**

Output tokens, the ones Claude generates, are priced at five times input tokens, the ones sent in the request, on three Claude API models. Per 1M tokens, `claude-opus-5-6` charges $20.00 for output and $4.00 for input, `claude-sonnet-5-6` charges $10.00 and $2.00, and `claude-haiku-5-5` charges $0.50 and $0.10. The absolute prices differ widely among these three, while the 5:1 ratio is identical.